**Avoiding work on calls that are already answered**

To keep from handling a call that has a result, a Claude Managed Agents client using async tools, the mode where calls overlap with the agent's work, maintains a set of finished call IDs. It ignores tool-use events found in that set, and custom tool code should look at the set again just before an irreversible step. The field that identifies the call depends on the event: read `mcp_tool_use_id` from `agent.mcp_tool_result`, `custom_tool_use_id` from `user.custom_tool_result`, and `tool_use_id` from both `user.tool_result` and `agent.tool_result`.